Thirty-two is the default ceiling on concurrent sessions for a Claude Code Remote Control server, the terminal process that waits for connections from your phone or browser. To choose a different maximum, start the server with the `--capacity` flag and a number after `remote-control`. Single-session mode, selected with `--spawn=session`, doesn't allow this flag.

```bash
claude remote-control --capacity 4
```